A school district's field-trip planner, written in Java, should check the forecast, add up headcounts and show teachers one answer. The two tools already exist as `BetaRunnableTool` objects named `getWeather` and `calculateSum`; what's missing is the code that drives them.

The Java SDK's tool runner, in beta on Claude Platform, runs the tools when Claude calls them. It is built from `MessageCreateParams`, and because Java has no `until_done()` shortcut, the code iterates to the end and keeps the last message:

```java
BetaToolRunner runner = client.beta()
    .messages()
    .toolRunner(MessageCreateParams.builder()
        .model(Model.CLAUDE_OPUS_5_6)
        .maxTokens(1024)
        .addUserMessage("What's the weather like in Denver? Also, what's 22 + 19?")
        .addTool(getWeather)
        .addTool(calculateSum)
        .build());

BetaMessage finalMessage = null;
for (BetaMessage message : runner) {
    finalMessage = message;
}
for (BetaContentBlock block : finalMessage.content()) {
    block.text().ifPresent(textBlock -> IO.println(textBlock.text()));
}
```

The `ifPresent` call prints only the blocks that carry text.